`video-sdk/linux` is a skill in the Zoom plugin, a Claude plugin kept in the `partner-built` folder of Anthropic's knowledge-work-plugins GitHub repository. The skill gives guidance for developing with the Zoom Video SDK on Linux. Its description reads: "Zoom Video SDK for Linux - C++ integration for video sessions, raw audio/video capture, screen sharing, recording, and real-time communication". Its file is `partner-built/zoom-plugin/skills/video-sdk/linux/linux.md`.